Ravi is a data engineer with one Claude Code session open in his terminal. He wants a quick way to push that session into the background and switch to agent view, and he has been opening another terminal tab instead.

Claude Code has a single-key shortcut for this. In a session he started in the terminal, pressing `←` while the prompt is empty backgrounds the session and opens agent view.

The Boolean global config key `leftArrowOpensAgents` controls the shortcut. Its default is `true`, so it works without setup. When agent view is available, `/config` lists the key as **← opens agents**, which is where Ravi can check it if the arrow does nothing. In a file, the key belongs in `~/.claude.json`, since Claude Code ignores it in `settings.json`.